Start small, then scale: an analyst setting up a Retrieve, Analyze and Create workflow with Claude should first try it on a smaller dataset and only later apply it to the full analysis. This advice appears among the next steps in the Claude Academy tutorial "Financial analysis workflows with Claude", which covers investment memos, competitive analysis presentations and portfolio performance reviews.